Tooling choice matters when an Anthropic organization handles customer-managed encryption keys (CMEK) programmatically. The Claude Admin API's endpoint coverage shows no `ant beta:organization` command for these external keys, which leaves the SDK accessor and the REST path `/v1/organizations/external_keys`. Through the SDK, a key can be created and validated; in Python spelling those operations are `client.beta.organization.external_keys.create` and `client.beta.organization.external_keys.validate`.